**`allowed_domains` and `blocked_domains`: no schemes, ports or wildcards**

`allowed_domains` and `blocked_domains` in Claude Managed Agents (beta header `managed-agents-2026-04-01`) list hosts for the `web_search` and `web_fetch` tools, and they refuse several URL-like forms. A scheme (`https://example.com`), a port (`example.com:443`) and a wildcard (`*.example.com`) are all rejected. So is a path on a `web_fetch` domain, such as `example.com/*`. In each of these cases the accepted form is plain `example.com`, as this Python config entry shows:

```python
{"name": "web_fetch", "blocked_domains": ["example.com"]}
```